**Why would `content` be null on my `anthropic_beta_memory` data source, and how much text can it hold when it isn't?**

`content` is `null` when the response uses `view=basic`. The `view` argument of this Anthropic Terraform provider data source takes "basic" or "full" and determines whether the memory's text is included, so check which view the response used.

When the text is included, the read-only `content` attribute is a String that holds the memory's UTF-8 text content. A memory is a text document at a path inside a memory store, and its content has a maximum size of 100 kB, which is 102,400 bytes.